**Q: After Claude for Manufacturing connects a new system, how do the other skills read its data, and what happens to a field they have no place for?**

Step 9 of the custom-connector skill maps the new system onto the plugin's consolidated dataset schema, the shared shape that downstream skills read, so they use the data without knowing it is new. Closed-job cost, for example, goes to the actual-cost columns of `production_work_orders`. Where the schema has no home for a field, the skill tells Claude to say so and stop. Either the dataset contract gains the field with a version bump, or the field stays out. Claude is told never to claim "no downstream skill changes" for a field no skill can read.